**`sudo mkdir -p /mnt/memory`: the only directory you create**

`sudo mkdir -p /mnt/memory`, followed by `chown`, prepares a non-macOS host for memory stores in Claude Managed Agents self-hosted sandboxes (beta). Run it as shown before starting the worker, so that the user the worker runs as can write there:

```bash
sudo mkdir -p /mnt/memory && sudo chown "$USER" /mnt/memory
```

It creates the parent directory and nothing below it. Leave per-store paths such as `/mnt/memory/user-preferences` alone, because the worker fails the work item when anything, an empty directory included, already occupies a store's path. macOS hosts skip this command and follow separate steps.